**Questions and answers: where actions fit when extending the email-agent demo**

*What can be added to the email agent's interface?*

The email-agent demo in the anthropics/claude-agent-sdk-demos repository has a UI State and Components System. It lets a developer create UI components that are persistent and interactive and that both display and manipulate structured data in the email agent.

*How much work is one new component?*

There are four pieces. The developer creates a UI state template that defines the data, creates a React component, registers the component in `ComponentRegistry.ts`, and creates an action that updates the state.

*Where does the action go, and how does it describe itself?*

An action is a TypeScript file in `agent/custom_scripts/actions/`, such as `update-my-state.ts`. It exports a `config` of type `ActionTemplate` with `id`, `name`, `description`, `icon` and `parameterSchema`. The last field declares the inputs as an object schema with `properties` and a `required` list:

```typescript
import type { ActionTemplate, ActionContext, ActionResult } from '../types';

export const config: ActionTemplate = {
  id: 'update_my_state',
  name: 'Update My State',
  description: 'Update the state and show component',
  icon: '📝',
  parameterSchema: {
    type: 'object',
    properties: {
      name: { type: 'string', description: 'Item name' }
    },
    required: ['name']
  }
};
```

*Where does the action's logic go?*

The same file exports an async function named `handler`. Its first argument is `params`, its second is a `context` of type `ActionContext`, and it returns `Promise<ActionResult>`:

```typescript
export async function handler(
  params: { name: string },
  context: ActionContext
): Promise<ActionResult> {
  // read, modify and save state, then return an ActionResult
}
```

*Which import supplies the types?*

`ActionTemplate`, `ActionContext` and `ActionResult` are all imported from `'../types'`, as the first code block shows.